`oauth_scope = "workspace:developer"` on an `anthropic_federation_rule` confines a workflow to workspace-level work on the Claude API. A workflow that authenticates through such a rule can use the Anthropic Terraform provider to manage resources inside the workspace. It can't manage organization resources, which include workspaces themselves, service accounts, federation issuers and federation rules.